**One document for legal, one comment for the tracker**

A launch review has two audiences, so it produces two mandatory pieces. People inside the privilege circle get the privileged memo, which is internal legal work product stored in the matter file: Drive, a DMS or the location the plugin config names. The tracker gets only a redacted comment, printed after the memo, below a `---` divider and the header `## SAFE TO POST TO TRACKER (non-privileged)`, so that the user cannot miss it. Producing both, in that order, is Step 6 of the launch-review skill in the product-legal plugin of Anthropic's claude-for-legal GitHub repository.